**Using Claude Tag when a compliance configuration blocks it**

A separate Claude organization that lacks the blocking compliance configuration is the route to raise with your account team, after which the Slack workspace gets connected to that organization in place of the original one. Before asking, confirm which organization the workspace is currently paired to, because this route applies when the pairing already points to the intended organization. These steps are for the case where a compliance configuration prevents an Owner from turning on **Enable Claude Tag in Slack**.